**I thought Claude Code's cost figure ignored the extra charge for US-only inference. Is that still true for our data-residency workspace?**

That belief dates from before Claude Code 2.1.239. The release of August 21, 2026 changed cost estimates to include the 1.1× premium for US-only inference on data-residency workspaces. It applied to three places where Claude Code estimates cost: the `/cost` command, the status line, and the `--max-budget-usd` option. If you were multiplying those figures by 1.1 yourself, doing so after that change would count the premium twice. The premium concerns data-residency workspaces specifically, and `claude --version` shows whether your installation is 2.1.239 or newer.